The MCP server for a climbing gym's route-setting schedule verifies agent tokens against whichever public key comes first in the published set. It worked until a second key was published. These tokens are JWTs that a self-hosted Claude Managed Agents server signs to name an agent, and the token's header says which key to use.

The receiver fetches the key set from `<issuer>/.well-known/jwks.json`, where the issuer is the URL at which the operator publishes public keys. If the Managed Agents server sets `jwks_uri`, the set is at that URL instead. The right key is the one whose ID matches `kid` in the header, and the signature must verify under it. With an RSA key, the algorithm is `RS256`.

The header needs one more test: `typ` must be `agent+jwt`, or the receiver refuses the request.